**Pausing an action until a manager approves it**

Farah builds an agent that handles purchase requests. Certain actions need a manager's sign-off in the company's web app, and the manager may answer hours later.

The TypeScript Agent SDK supports this with a `PreToolUse` hook, which decides on a pending tool call. When the hook returns `permissionDecision: "defer"`, the `SDKResultMessage` has `stop_reason: "tool_deferred"`, and its `deferred_tool_use` field carries the pending tool's `id`, `name` and `input`.

```typescript
// inside the loop over query() messages
if (
  message.type === "result" &&
  message.subtype === "success" &&
  message.stop_reason === "tool_deferred" &&
  message.deferred_tool_use
) {
  const { id, name, input } = message.deferred_tool_use;
  console.log(message.session_id, id, name, input);
}
```

Farah reads that field to show the request in her own approval screen and saves the `session_id`. To continue once the manager responds, her app resumes with that same `session_id`.